# Errata for a Claude API workshop handout, issued June 2025

Five statements in the handout were overtaken by platform changes. Attendees should apply these corrections.

**Page 3: "Base64-encode every image and PDF."** Encoding became optional on February 27, 2025. The Messages API added URL source blocks, which reference an image or PDF directly through a URL.

**Page 5: "A history with tool blocks needs its tool definitions."** From February 27, 2025, a Messages API request could include `tool_use` and `tool_result` blocks while providing no `tools` at all.

**Page 6: "Bash and text editing are part of computer use."** The versions released on February 24, 2025 separated them from the computer use system prompt. `bash_20250124` and `text_editor_20250124` kept the functionality of their predecessors and required no beta header. `computer_20250124` did require one, `computer-use-2025-01-24`.

**Page 8: "Put cache control on any block inside a tool result."** Cache control is the marker used for prompt caching. Since May 1, 2025, its place was directly in the parent `content` block of `tool_result` and `document.source`. When the API found it on the last block of `tool_result.content` or `document.source.content`, it applied the marker to the parent for backward compatibility. On any other inner block, the result was a validation error.

**Page 11: "The thinking block shows every step in readable form."** This does not describe the default for Claude 4 models (Claude Opus 4 and Claude Sonnet 4). As of May 22, 2025, their extended thinking returned a summary by default, and the full thinking came back encrypted in the `signature` field of the `thinking` block.